**Bash tool: typical jobs**

The bash tool (`bash_20250124`) lets Claude request shell commands that a developer's application runs, and its common jobs on the Claude API fall into four groups:

- Environment setup, such as installing packages and configuring environments.
- Development workflows, covering build commands, tests and development tools.
- System automation, which includes running scripts, managing files and automating tasks.
- Data processing, meaning processing files, running analysis scripts and managing datasets.